An accountant who wants continued QuickBooks access in Claude should connect "Intuit Accountant Suite [Beta]", while other users should connect "Intuit QuickBooks". The move is needed because an existing connector will be removed from the directory on Dec 22, 2026, and will cease to function in January 2027. That outgoing connector is labeled "[Retiring] Intuit QuickBooks", and its listing is where both replacements are named.